# Minutes: research group meeting on Claude model access

*An illustrative meeting held in late April 2026.*

**Item 1: the Claude Sonnet 3.7 baseline.** The group's replication study called `claude-3-7-sonnet-20250219`. Anthropic retired that model on February 19, 2026, and all requests to it have returned an error since. Claude Sonnet 4.6 was the recommended upgrade. Because the study needs the original model, the group noted that researchers could request ongoing access through the External Researcher Access Program, an option announced with the retirement of Claude Sonnet 3.7 and Claude Haiku 3.5. *Action: submit a request.*

**Item 2: upcoming retirements.** On April 14, 2026, Anthropic deprecated Claude Opus 4 (`claude-opus-4-20250514`) and Claude Sonnet 4 (`claude-sonnet-4-20250514`), scheduling retirement on the Claude API for June 15, 2026. The recommended moves were Opus 4 to Claude Opus 4.8 and Sonnet 4 to Claude Sonnet 4.6. *Action: finish runs on both older models before June 15, and port the tooling.*

**Item 3: Claude Mythos Preview.** A member proposed adding it to the benchmark. It was announced on April 7, 2026 under Project Glasswing as a gated research preview for defensive cybersecurity work, with access by invitation only. The group has no invitation. *Action: remove it from the plan.*

**Item 4: recording model limits.** The hand-kept limits table has gone stale. The Models API added capability fields on March 18, 2026, returned by both of these calls:

```
GET /v1/models
GET /v1/models/{model_id}
```

The new fields were `max_input_tokens`, `max_tokens` and a `capabilities` object. *Action: log these three values with each experiment by querying the API.*